**How to page through every invite in an organization with the Claude API**

`GET /v1/organizations/invites`, the List Invites endpoint of the Claude API's beta organization API, returns an organization's invites one page at a time. These steps collect the full list using curl.

1. **Pick a page size.** The `limit` query parameter sets how many invites come back per page. Left unset, it is `20`, and it can be anything from `1` to `1000`.

```bash
curl -G https://api.anthropic.com/v1/organizations/invites \
    -d 'limit=1000' \
    -H 'anthropic-version: 2026-10-21' \
    -H "Authorization: Bearer $ANTHROPIC_API_KEY"
```

2. **Read the response.** The invites are in `data`, an array of `BetaOrganizationInvite` objects. Beside it are `first_id` and `last_id`, each a string or null, and the boolean `has_more`.

3. **Check `has_more`.** It tells you whether more results remain in the direction you requested. When it is `false`, you have reached the end in that direction.

4. **Move forward with a cursor.** A cursor is an object ID that marks a position in the list. `after_id` returns the page immediately after the object you name, so pass it the `last_id` from the previous response, stored here in the shell variable `LAST_ID`:

```bash
curl -G https://api.anthropic.com/v1/organizations/invites \
    -d 'limit=1000' \
    -d "after_id=$LAST_ID" \
    -H 'anthropic-version: 2026-10-21' \
    -H "Authorization: Bearer $ANTHROPIC_API_KEY"
```

5. **Repeat** steps 2 to 4 while `has_more` is `true`.

Going backward uses the other pair. `before_id` returns the page immediately before the named object, and `first_id`, the first ID in `data`, is the value to give it.